A runbook for a car-wash franchise's IT contractor needs exact clicks. The franchise runs an internal supply-ordering assistant on Claude Platform on AWS, Anthropic has approved it for a beta, and the draft says only "agree to the conditions somewhere in settings."

For Enterprise Frontier Safeguards (EFS, in beta), the steps are:

1. On the **Claude Platform on AWS** service page in the AWS Console, select **Admin** and click **Sign in**.
2. Open the Claude Console's Programs page, https://platform.claude.com/settings/programs.
3. Click **Accept terms** on the **Enterprise Frontier Safeguards** card.
4. If that button is absent, click **Open Verification Portal** on the same page, then click **Accept terms** in the portal. The portal can ask for confirmation of the program requirements first.

The runbook should warn that accepting turns on the Compliance API and that access also needs Anthropic's record that the organization doesn't process protected health information.